After a day of back-to-back interviews, Kwame, a staff engineer at an education company, suspects that his team settled something in the messaging channels without him and that a few people are still waiting for his reply.

With a chat tool connected, the `/standup` skill in the Engineering plugin of Anthropic's knowledge-work-plugins repository covers both worries. The skill names this connector with the placeholder `~~chat` and gives Claude two instructions for when it is available: scan for relevant discussions and decisions, and flag threads needing the user's response. Kwame types `/standup`, and Claude looks through chat while gathering his recent activity, so the decisions and the unanswered threads come up as he prepares his update. These two steps depend on the chat connector. In standalone mode, with no tools connected, Claude works from what Kwame tells it.